An owner of a Claude Team or Enterprise organization might want to stop members from using their Claude accounts to sign in to other apps, or to allow only some apps. Neither control exists: disabling the capability and narrowing it to selected apps are both unavailable to owners. This applies to the beta feature named signing in to other apps with Claude.